**We log every run of our hosted agent. What does the last message before the stream closes tell us, and how do we check that the run succeeded?**

That last message is the Claude Agent SDK `ResultMessage`. From the server in the Claude Cookbook "Hosting your agent" notebook (May 22, 2026, Python), it includes `subtype`, `duration_ms`, `duration_api_ms`, `is_error`, `num_turns`, `session_id`, `stop_reason`, `total_cost_usd`, `usage`, `result` and `structured_output`.

For a success check, the notebook's completed run on `claude-sonnet-4-6` showed these values:

```json
{"subtype": "success", "is_error": false, "stop_reason": "end_turn"}
```

The same message gave `duration_ms` of 8163 and `duration_api_ms` of 8025, and its `session_id` identifies the SDK session that the run belonged to. The server sends `event: done` right after it.